The `examples/` directory in `anthropic-sdk-python`, `anthropic-sdk-typescript`, `anthropic-sdk-java`, `anthropic-sdk-go`, `anthropic-sdk-ruby`, `anthropic-sdk-csharp` and `anthropic-sdk-php` gives the exact syntax for refusal fallback (falling back after a refusal) in each of those languages. The programs there can be run. A developer implementing the feature should fetch the ones from the repository for the language in use instead of translating an example written for a different language. `anthropic-sdk-rust` has no refusal-fallback programs.